**What permission rules and the sandbox cover for plugins**

Claude Code's permission rules and sandbox cover the tool calls that Claude makes. They don't cover the code a plugin runs by itself. Claude Code runs five kinds of plugin code outside the sandbox: hooks, monitors, MCP servers, LSP servers, and the processes that a mod starts. Having the sandbox and permission rules in place therefore doesn't remove the need to review a plugin before you install it.